# Interface Spec: A Chat Window That Survives a Model Handover

This spec covers a chat front end that streams from `claude-opus-5-6` on the Claude API with server-side fallback, a beta (header `server-side-fallback-2026-07-01`) in which the API retries a refused request on another model. A `fallback` content block marks each handover.

**Append-only transcript.** The window never erases text. The retry happens on the stream that is already open, and nothing that the client has received is taken back.

**Waiting state.** Keep the spinner up until the first event. If the refusal comes before any output, that event is held until the fallback attempt starts. `message_start` then already names the fallback model, and the `fallback` block precedes the answer.

**Handover marker.** If the refusal comes partway through, the open block closes, the `fallback` block arrives and the new model carries on. The block consists of a `content_block_start` and a `content_block_stop` with no deltas, so draw the divider without waiting for more. A request with a schema might get no fallback at this point, so the window also needs a refusal state.

**Model badge.** After a partway refusal, `message_start` shows the requested model. Update the badge from the last `fallback` block's `to.model`, or from the `fallback_message` entry in the final `message_delta`.

**Debug panel.** Label `usage.service_tier`, `usage.inference_geo` and `usage.speed` as belonging to the attempt that opened the stream, because they come from `message_start`.

**Earlier blocks.** The fallback model picks up from the first model's `text` blocks alone. Other blocks remain in `content` unread by it, so the window shouldn't present them as context that the new model used. A request that enables Resumable Messages follows different rules for which blocks stay.